# Reference cards: what three Claude Marketplace products draw on

Claude Marketplace is where teams find partner tools and services for getting more from Claude. These cards cover three products from the additions of November 4, 2026, each summarized from Anthropic's description by the material it works on.

**Rubrik Code Guardian**
- *Works on:* a secure copy of repositories in GitHub or Azure DevOps.
- *Does:* uses frontier AI models from Anthropic to review that copy for multi-step attack paths.
- *Serves:* security and engineering teams.
- *Result:* issues can be ranked by severity, and critical ones that are confirmed become tracked tickets.

**Zoom Agentic Search**
- *Works on:* the latest meeting summaries, work conversations, documents and connected third-party sources.
- *Does:* answers questions inside Claude.
- *Serves:* teams, as one of the productivity apps.
- *Result:* permission-aware results, with no need to analyze raw transcripts or chain tools together.

**Glean**
- *Works on:* company knowledge and workflows, which it connects across systems.
- *Does:* helps people find answers and finish multi-step tasks across connected apps.
- *Serves:* employees.

Zoom Agentic Search and Glean both help people get answers from work information, and Anthropic grouped both under productivity. Rubrik Code Guardian sits in the group for securing code and systems.

One purchasing arrangement covers partner solutions like these three. An enterprise customer that is eligible can direct a portion of its committed Anthropic spend to them, so a single commitment serves for Claude and for partner products. That is true for a first purchase and for an expansion with a platform the customer already uses.